**Q: If I want my MCP host to load tools on demand, do I stop calling `tools/list`?**

No. In progressive tool discovery, the Model Context Protocol (MCP) host still fetches tool definitions through `tools/list` as normal. What changes is the step after the fetch:

1. The host defers injecting those definitions into the model's context.
2. The host gives the model a lightweight meta-tool named `search_tools`, which is a tool for finding other tools.
3. The host loads full definitions into context only as needed.

The host therefore has the definitions it fetched from its servers, while the model starts out seeing the search tool instead of the whole set. The deferral applies to injecting definitions into the context window, and the `tools/list` request itself stays as it was.